Once her agent's callback registration was granted without an end date, Ingrid removed every periodic call to the server. She now wonders whether she would hear about delivery trouble at all.

The MCP Events Extension (SEP-3415, 2026-10-05) says that clients with no-expiry webhook subscriptions (`refreshBefore: null`) SHOULD still make two calls occasionally.

- `events/subscribe`, repeated with the same subscription key. Its response advances the cursor, the client's resume position, during quiet periods. It also surfaces delivery problems in `deliveryStatus` and reactivates suspended delivery.
- `events/list`, which lists the server's event types. Calling it periodically bounds how long a descriptor change can go unnoticed by a client with no live connection.

Ingrid should restore both on a relaxed schedule. What no expiry changes is that correctness no longer depends on these calls.